An associate counsel finishes reviewing a dependency list and wants to attach the write-up to a ticket so that engineers can start fixing things. The ticket's readers are not all part of the legal matter. The `/oss-review` skill in Anthropic's claude-for-legal ip-legal plugin addresses this moment.

It notes that the memo and any dependency list reviewed may be privileged, confidential or both, and that the output inherits that status from the material reviewed. The memo should be distributed only within the privilege circle. It opens with a work-product header taken from the `## Outputs` part of `~/.claude/plugins/config/claude-for-legal/ip-legal/CLAUDE.md`, and that header should be stripped before any external delivery. The skill explicitly includes attaching the memo to an engineering ticket outside the privilege circle, so she removes the header before attaching anything there.